# Accounting note: requests and cache writes after a Claude refusal

Two quantities matter when a refused Claude request is retried on another model: how many requests are sent, and whether a cached conversation is billed as a cache write again.

**Number of requests.** Server-side fallback, where the API performs the retry, needs one request. Client-side fallback, beta middleware in the Claude SDKs, needs two, because the SDK receives the refusal and then sends the original request to the next model on the developer's list. If that model declines as well, the middleware continues down the list, and each retry is a separate request at the fallback model's prices. A list that ends without an answer yields the last refusal, not an error.

**Cache writes.** Fallback credit is the mechanism that keeps a retried, cached conversation from being billed as a second cache write. The client-side middleware redeems the credit with no work from the developer. An application that calls the Claude API over HTTP, or that needs custom logic, writes its own retry and uses fallback credit there.

| Approach | Where the retry happens | Best fit |
|---|---|---|
| Server-side fallback | In the API | Whenever it is available |
| Client-side fallback (beta) | In the SDK | SDK callers whose model or platform the API can't retry for |
| Hand-written retry with fallback credit | In the application | HTTP callers and custom logic |

Request count favors server-side fallback wherever a team can get it. Control is one of the reasons to pick the client-side option: the developer chooses the fallback models and can keep each conversation on the model that answered.